Shared live artifacts in Claude Cowork, the artifacts made in Cowork before August 19, 2026, come with a warning: open them only when they come from people you trust. Someone else's artifact deserves the same treatment as a file from an unknown sender. Once opened, a shared live artifact connects to the viewer's own connectors and data sources.